A `.partial.md` file in a `/math-proof:siege` run, such as `DIR/r3_q{k}.partial.md` or `DIR/r3_verify.partial.md` in the run directory, holds the unfinished notes of an engine that was cut off. The skill's FINALIZE BRIEF, in the math-proof Claude Code plugin, treats such notes as unverified, so a proof found in one is a lead to check, not a result. For a cut-off verify report, the gaps it lists are still worth checking, but the absence of its final verdict tells the judge nothing either way.